# Architecture decision record: no global "thinking off" flag

**Proposal.** Add one gateway flag that turns off thinking for every Claude request, across the Claude API, Amazon Bedrock and Microsoft Foundry.

**Decision.** Rejected in favor of a setting per route.

**Platform coverage is sufficient.** Turning off thinking is stable on all three of our platforms. It is also stable on Amazon Bedrock (bedrock-runtime), Claude Platform on AWS, and Claude Models on Google Cloud in both the Anthropic managed and Google managed forms. The feature is eligible for zero data retention (ZDR), with restrictions on Covered Models.

**Model coverage is limited.** Ten models support the feature: `claude-opus-5`, `claude-sonnet-5-5`, `claude-sonnet-5`, `claude-haiku-5-5`, `claude-haiku-4-5-20251001`, `claude-opus-4-8`, `claude-opus-4-7`, `claude-opus-4-6`, `claude-sonnet-4-6` and `claude-opus-4-5-20251101`. A model that always thinks refuses the flag with a 400 `invalid_request_error` such as:

```text
"thinking.type.disabled" is not supported for this model. Use "thinking.type.adaptive" and to minimize thinking, set "output_config.effort" to "low".
```

Substituting `"between_tools"` on such a model returns that message again with the other name. Routes on a model that always thinks will send no `thinking` field and use lower effort, or they will switch to one of the ten.

**One route should keep thinking despite support.** The invoice route runs `claude-haiku-5-5`, returns JSON and calls our own vendor-lookup tool. With thinking off, Claude Haiku 5.5 can skip a needed call, and requests that combine JSON output with our own tools should use adaptive thinking. The route is configured as follows:

```json
{"thinking": {"type": "adaptive"}}
```